# Decision guide: which Claude Desktop tools to turn off when a launcher has its own sandbox

An administrator who starts Code sessions in Claude Desktop on 3P through a corporate launcher (the organization's program for starting Claude Code) may confine Claude Code on macOS with the organization's own sandbox. That sandbox doesn't cover everything, because Claude Desktop itself runs some of Claude's tools, outside both the launcher and the sandbox. The table lists four such groups, which are among those tools and not necessarily all of them.

| Runs outside the sandbox | How to turn it off |
| --- | --- |
| The development server for the Browser pane, and the Terminal pane's tools | Add `mcp__Claude_Browser__preview_start` and `mcp__terminal` to `disabledBuiltinTools` |
| The pull request tools, and the tools that act on the Mac, such as showing a file in Finder | Add `mcp__ccd_pr` and `mcp__ccd_host` to `disabledBuiltinTools` |
| Worktree hooks of a repository or a user's plugin | Set `allowManagedHooksOnly` to `true` in Claude Code's managed settings |
| Users' local MCP (Model Context Protocol) servers | Set `isLocalDevMcpEnabled` to `false` |

**Can a sandboxed command create something that later runs unconfined?** It can with worktree hooks. A command is able to add one to the repository's Claude Code settings, and Claude Desktop runs it outside the sandbox unless `allowManagedHooksOnly` is `true`.

**Do users rely on local MCP servers inside the sandbox?** If so, weigh the last row carefully. Setting `isLocalDevMcpEnabled` to `false` also stops local servers inside the sandbox, so it can't be used to stop only the ones outside.

**Which key takes tool names?** Only the first two rows use `disabledBuiltinTools`, with four entries in total. Hooks and local servers each have a separate key.